On Foundry, Claude Desktop on third-party (3P) deployments starts with tool search off, meaning that the on-demand loading of MCP tool definitions is not active. The same holds for Vertex AI, Bedrock and Bedrock Mantle when the base URL is not at Amazon's or Google's own host. Turning it on there takes `toolSearchEnabled` set to `true`. Gateways behave the other way and keep tool search on until the key is `false`. Base URLs at Amazon's or Google's host, including PrivateLink and Private Service Connect names, also get tool search by default on those three providers.